Reading down a page of organization events from the Compliance API means moving backward in time, because the latest event sits at the top. Timestamps alone cannot settle every position, since a file upload and a project change might be logged with matching times. The Activity Feed, which records these resource events, handles that case with a second key: ties in `created_at` are broken by activity ID.